Written advocacy should be thorough: it covers the points, builds out the authority and anticipates how the other side will respond. Oral argument is a different craft, so a drafter needs to know which one is wanted before starting. For that reason Claude is told to ask up front whether the work is a written submission or an oral argument when it runs `brief-section-drafter`, the brief-drafting skill of the litigation-legal plugin in Anthropic's claude-for-legal repository.